In code review for a PHP sheet-music shop, one line stands out. The shop's backend runs on Google Cloud and will have Claude write programme notes, and the author built the connection with `new Vertex\Client(...)`, the way the direct client is built elsewhere.

That line cannot work, because the Google Vertex AI client in Anthropic's PHP SDK has a private constructor. A static factory method, `fromEnvironment()`, creates it. First add the package that this client needs:

```bash
composer require google/auth
```

Then replace the line:

```php
use Anthropic\Vertex;

$client = Vertex\Client::fromEnvironment(
    region: 'global',
    projectId: 'my-project-id',
);
```

`region:` and `projectId:` are named arguments, and the shop substitutes its own project ID. The import is `Anthropic\Vertex`, so the class appears in code as `Vertex\Client`.